"Measuring AI Fluency at Your Organization," the Anthropic webinar scheduled for October 13, 2026, listed several things its audience would learn. One was what AI Fluency is. Another was a set of lightweight ways for an organization to start collecting AI Fluency measurements in its own environment. The listing also covered how to turn what the organization finds into an enablement plan.